**What kinds of resources can show up on a deployment when I list them with the Anthropic Terraform provider?**

Three kinds. In the `anthropic_beta_deployments` data source, each deployment in `items` has a read-only `resources` list, which describes what gets attached to sessions created from that deployment. An entry in `items.resources` uses one of three nested attribute types: `file`, `github_repository` or `memory_store`. A `file` points at a previously uploaded file, a `github_repository` points at a repository by URL, and a `memory_store` points at a store by its ID. The list echoes the input that the deployment was given, minus write-only credentials. The provider is in public beta, so breaking changes are possible.